Self-hosted Claude Managed Agents, the option in which you run both the Managed Agents service and its sandboxes on your own infrastructure, uses three separate credentials. The server API key belongs to your applications, the `ant` CLI, and the admin CLI, and it authenticates requests to your server. The inference credential stays with the server and authenticates its model calls to your inference provider. The environment key goes to the workers that poll the server, and it authenticates one environment's work queue and that environment's sessions.